# Questions and answers for MCP client authors

These answers concern the Model Context Protocol (MCP), protocol version `2026-07-28`. An MCP client is the component of an AI application that maintains a connection to one MCP server.

**Which method runs a tool, and what does the message contain?**
The method is `tools/call`. It is sent in standard JSON-RPC 2.0 format, and its `params` object has three members: `name` for the tool, `arguments` for its inputs and `_meta` for the standard per-request fields.

**How does a client know which response belongs to which call?**
Each request has a unique `id`, which correlates the request with its response. A call sent with `"id": 3` is answered by a message that also carries `"id": 3`.

**What must `_meta` include?**
Every MCP request must include `io.modelcontextprotocol/protocolVersion` and `io.modelcontextprotocol/clientCapabilities`. The client's identity, `io.modelcontextprotocol/clientInfo`, is a "should" rather than a "must": clients include it unless they are configured not to.

```json
"_meta": {
  "io.modelcontextprotocol/protocolVersion": "2026-07-28",
  "io.modelcontextprotocol/clientInfo": {
    "name": "example-client",
    "version": "1.0.0"
  },
  "io.modelcontextprotocol/clientCapabilities": {
    "elicitation": {}
  }
}
```

Here `"elicitation": {}` declares that the client can gather additional input from the user when the server requests it.

**Can a tool return JSON?**
Yes. A `tools/call` result can include a `structuredContent` field that holds a JSON value, known as structured content. It is optional, and a tool may return only text in its `content` array.

**Does a client have to load every tool at the start?**
No. Clients that federate many servers can use progressive tool discovery instead of loading all tools upfront.